Some failed calls from the Claude API Go SDK are transport-level problems, not error responses from the API. One form is a `*url.Error` that wraps a `*net.OpError`. Such an error does not unwrap into `*anthropic.Error`, the type used for non-2xx responses, so Go code detects it when `errors.As(err, &apierr)` returns false and handles it in the `else` branch of that check.